Lena built a review queue in which a hook postpones risky tool calls until a colleague has looked at them. When someone reopens the conversation the next morning, she does not want the postponed call to run just because the session was picked up again.

Version 0.3.328 of the Claude Agent SDK for TypeScript added `CLAUDE_CODE_DISABLE_DEFERRED_TOOL_RESUME` for this purpose. It stops `resume` and `continue` from running a tool call that a hook deferred.

Where she sets it matters. The variable has to go in the SDK's `env` option, because settings can't set it. Lena's first idea was to put it in the project's settings file, which would not have worked, so she adds it to the `env` option in the code that resumes or continues the session.